For a JWT from an OIDC identity provider to mint a Claude Platform token that acts as a service account, something has to tie that provider to the account and state which JWTs qualify. In Workload Identity Federation (WIF), that binding is the federation rule, recognizable by the ID prefix `fdrl_`. The registered provider is the rule's issuer, the service account is its target, and its match conditions are what an incoming JWT has to satisfy.